Reviewing how a dream arrived at its output remains possible after the job has ended. Every dream in Claude Managed Agents (research preview), which rebuilds a memory store from past transcripts, runs its pipeline inside an underlying session. That session gets archived, not deleted, when the dream hits a terminal state, so the transcript survives. While the dream is still in progress, the same session's event stream reveals its reads and writes as they happen. The ID to use for either purpose is in the dream's `session_id` field, which is set once the status is `running`.